An inline visual from Claude, a diagram, chart or tool drawn within a chat answer, can be revised through conversation. Claude redraws it when the user says what is missing, too simple or off, for example to add a layer or make the practice harder. If it renders oddly, with overlapping elements or cut-off labels, the user can ask Claude to fix the formatting. The feature is in beta on all plans, on claude.ai web and the desktop apps, not yet on mobile.